# Memo to a new teammate: treat the `tools` array as fixed for the turn

Welcome to the team. Our sales assistant uses programmatic tool calling on the Claude API with the Python SDK: Claude writes code, the code runs in a code execution container, and it calls our tool. The feature requires code execution tool version `code_execution_20260120` or later.

We declare two tools side by side:

```python
TOOLS = [
    {"type": "code_execution_20260120", "name": "code_execution"},
    {
        "name": "query_database",
        "description": "Execute a SQL query against the sales database. Returns a list of rows as JSON objects.",
        "input_schema": {
            "type": "object",
            "properties": {
                "sql": {"type": "string", "description": "SQL query to execute"}
            },
            "required": ["sql"],
        },
        "allowed_callers": ["code_execution_20260120"],
    },
]
```

The `allowed_callers` entry enables calls from code. It guides Claude without blocking direct calls, so we still handle those.

Please send `TOOLS` unchanged on every request in a turn, including the continuation that returns a result to paused code. There are two reasons. If the `code_execution` entry is missing, the paused script has no way to resume. And the array on the continuation defines which tools Claude and the script can use from then until the turn is over.

One more detail concerns IDs. A paused response shows a `server_tool_use` block with an ID such as `srvtoolu_abc123` and a `tool_use` block with an ID such as `toolu_def456`. Our result answers the second one:

```python
{
    "type": "tool_result",
    "tool_use_id": "toolu_def456",
    "content": '[{"customer_id": "C1", "revenue": 45000}, {"customer_id": "C2", "revenue": 38000}, ...]',
}
```

The `srvtoolu_...` ID identifies the code run and does not belong in that field.